For her newsletter on developer tooling, Joy wants to know which Model Context Protocol (MCP) servers have changed recently. Her workaround is to save the whole list on two different days and compare the files line by line.

The MCP Registry REST API, which is in preview, can do that narrowing for her. Its `GET /v0.1/servers` endpoint accepts an `updated_since` query parameter and returns the servers updated since the given moment. The timestamp is written in RFC 3339 date-time format. To see servers updated since 2025-10-23, she runs:

```bash
curl "https://registry.modelcontextprotocol.io/v0.1/servers?updated_since=2025-10-23T00:00:00.000Z"
```

The API is unauthenticated and read-only, so Joy needs no credentials. The filtered results also include deleted servers, so not every entry she receives is a fresh release.